# Briefing: the stated limits of the bar-prep-questions skill

**Subject.** `/law-student:bar-prep-questions` is a skill in the law-student plugin, published in Anthropic's claude-for-legal GitHub repository. It instructs Claude to write bar practice questions and explain the answers. The skill is explicit about how far students should trust it.

**Scope.** Three disclaimers define its role. It is no substitute for a bar prep course: commercial courses carry the full curriculum, and the skill is "supplemental drilling." It makes no prediction about the exam, on the ground that nobody can, and it tells students to study everything. It also does not pass the bar for anyone.

**Flags on doubtful rules.** Claude is directed not to present a rule it lacks confidence in as settled. Such a rule must carry `[UNCERTAIN]` or `[VERIFY]`. Either marker means the student should confirm the cited rule in their prep course before depending on the question. The skill reasons that skipping a rule costs less than stating a wrong one with confidence, which makes for a worse study session.

**A standing warning on multiple-choice explanations.** In MBE mode, named for the Multistate Bar Examination, each answer explanation closes with a citation check. It discloses that an AI model generated the rules and any cited cases and that none of them has been verified. Two failure types are named: statements that get a rule's elements wrong, and statements that mix up jurisdictions.

**What this asks of the student.** The citation check gives the instruction directly: "Before you commit a rule to memory for the bar, cross-check it against your prep course outline or a jurisdiction-specific source." That instruction covers the rules in an explanation generally, so an unflagged rule still needs checking before it is memorized.